**How to install the Zoom plugin for Claude and plan a customer-side Cobrowse SDK integration**

The Zoom plugin is a partner-built Claude plugin in Anthropic's knowledge-work-plugins GitHub repository, meant for planning, building and debugging Zoom integrations. The steps below follow its README and the customer integration example in its Cobrowse SDK skill.

**Install the plugin.** The directory `partner-built/zoom-plugin` is installed as a local Claude plugin. Its manifest is at `.claude-plugin/plugin.json`, and the Zoom MCP connectors bundled with it are defined in `.mcp.json`.

**Export tokens for the bundled servers.** Before using the bundled MCP servers, export bearer tokens for whichever Zoom surfaces Claude should use:

```bash
export ZOOM_MCP_ACCESS_TOKEN="your_zoom_user_oauth_access_token"
export ZOOM_DOCS_MCP_ACCESS_TOKEN="your_zoom_docs_mcp_access_token"
export ZOOM_WHITEBOARD_MCP_ACCESS_TOKEN="your_zoom_user_oauth_access_token"
```

**Choose a starting workflow.** The plugin implements slash workflows as skills under `skills/`. The `/start` workflow takes a Zoom app idea and routes it to the right product and build path, while `/setup-zoom-oauth` helps choose the auth model, scopes and redirect flow for a Zoom app.

**Order the customer-side work.** When the project uses the Cobrowse SDK, the skill's example file `skills/cobrowse-sdk/examples/customer-integration.md` says what the customer side should do and in what order. SDK initialization comes first. Next, the integration fetches a token that a server has generated. Starting the session is the third and final step. The same file links to a "Get Started" reference and an "API (official)" reference for more.